**Which part of `mongodb_on_cma` answers which question**

The `managed_agents/mongodb_on_cma` package in Anthropic's claude-cookbooks repository backs the cookbook "Fraud Review Agent with MongoDB Atlas and Claude Managed Agents". This guide matches common questions to the file or directory that holds the answer.

**How do the collection and its indexes get prepared?** Open `tools.py`. Its MongoDB Atlas setup code seeds the collection, builds the vector and Atlas Search indexes, waits for them to become queryable and synced, and runs a preflight.

**What determines the shape of a decision or audit document?** The answer is again `tools.py`, which has a second role. It holds the decision/audit document shapers that the notebook's `record_decision` handler and the AP2 module both use.

**Where are mandates signed and verified?** That work is in `ap2_mandates.py`, which implements signing and verification of AP2 (Agent Payments Protocol) mandates as ES256 JWTs. Following the notebook does not depend on reading the cryptography, since the notebook treats the module as a black box, calls `verify_mandates` and acts on its verdict.

**What makes the cookbook provider-agnostic?** Look at `embeddings.py`. It is an embedding and rerank client that presents the MongoDB Atlas AI endpoint through the `voyageai` interface.

**How can the agent query MongoDB from a shell?** The cookbook's Path B does this, and `self_hosted_sandbox/` is its Docker image. The self-hosted sandbox has `pymongo` inside, the agent queries from `bash`, and the credential `MONGO_URI` is an ordinary environment variable of the container. An import statement for this directory will not turn up anywhere, because it is not a Python module and nothing imports it.